**Are OpenTelemetry spans from the Claude API all ZDR-eligible across the board, or are there conditions?**

There are conditions. OpenTelemetry export from the Claude API is eligible for zero data retention (ZDR), but restrictions apply to Covered Models. A span also has no eligibility of its own: it takes the same ZDR eligibility as the feature that produced it, so check each feature whose activity you trace. HIPAA organizations can export metadata. Spans from an SDK follow a different route, traveling directly from your environment to your exporter. Once data has been delivered, the service you chose holds it outside Anthropic, under that service's retention and access controls.